**SCM connector (`--scm-connector-*` flags) in Claude Code self-hosted environments**

The `--scm-connector-*` flags of `claude self-hosted-runner orchestrator` configure the SCM connector, which isn't available, so leave them unset. The orchestrator is the optional process that starts runners as sessions queue in a self-hosted environment, a public beta on Team and Enterprise plans. Setting `--scm-connector-host` doesn't open a connection. The orchestrator retries it automatically, sending its existing environment secret on every attempt, with exponential backoff capped at 30 seconds plus jitter. Runners, which execute Claude Code cloud sessions on your hosts, still start as sessions queue.